**Q: We're on Claude Platform on AWS. What exactly goes in `external_key_id` for a KMS key, and does it matter which Region or account the key is in?**

On Claude Platform on AWS, the value for an AWS KMS key is the key's ARN. Send it to Update Workspace (`POST /v1/organizations/workspaces/{workspace_id}`, beta organization API):

```json
{"external_key_id": "<KMS key ARN>"}
```

Region and account both matter. Your organization's own key must be a single-Region key in the same Region as the Workspace. If that key is outside the Workspace's AWS account, the only way to attach it is by updating an active Workspace.

The general conditions also hold: customer-managed encryption keys (CMEK) must be enabled for your organization, and the field is write-once, so an attached key can't be detached or replaced.